**Q: Our image has Bash installed in a custom location that's first on `PATH`. That should be enough for a self-hosted Managed Agents worker, shouldn't it?**

No, `PATH` plays no part here. The worker's `bash` tool runs `/bin/bash` directly, so the binary has to exist at that exact path. A Bash installed somewhere else is not picked up through `PATH`.

This requirement covers every self-hosted worker for Claude Managed Agents (beta), whether you use the `ant` CLI or an SDK. The host must also be Linux or macOS. On a Mac, `/bin/bash` is the system Bash 3.2, so that is the version the tool runs.

```bash
test -x /bin/bash && /bin/bash --version
```